In a game studio that uses Claude for player-report triage, an IT lead marked a security control as not working and went on leave. Nobody else knew, and no ticket was opened for three weeks.

When someone attests to a control as Failed in Security posture, the Compliance API Activity Feed records an activity with the status `control_failed`. If the studio's security information and event management (SIEM) system stores these activities, a rule can alert so that someone follows up on the control:

```sql
type == "org_security_control_attestation_updated"
AND status == "control_failed"
AND actor.type != "system_actor"
```

Excluding `system_actor` matters because an automatic change keeps the `status` even though no person attested. The query is pseudocode that uses Activity Feed field names. It should cover the time since the rule's last completed run, judged by storage time.